Neither GUI framework is rated easier to learn than the other for a Zoom Video SDK for Linux app: both have a moderate learning curve, according to the Linux guide in the partner-built Zoom plugin. Where the ratings do differ is modern C++ support and performance. One framework gets better C++ support and slightly better performance, while the other is rated good on both counts. The one with the edge is Qt, and the one rated good is GTK.